**Letting WebFetch skip Anthropic's blocklist lookup**

Claude Code's WebFetch tool can be made to fetch URLs without first checking their hostnames against the safety blocklist that Anthropic maintains. It then tries whatever URL is requested, so anyone who needs to limit the domains that Claude reaches should add `WebFetch` permission rules. The switch is a setting, not an environment variable, and `CLAUDE_CODE_DISABLE_NONESSENTIAL_TRAFFIC` does not trigger it. To turn off the domain safety check, set `skipWebFetchPreflight: true` in Claude Code settings.